A director of a small literacy nonprofit has found a grant that suits her programs well. The fine print says the funder pays costs back after they are incurred, so the nonprofit would carry salaries and supplies itself until the money arrives. She wonders whether that matters if the application is strong.

The grant-rfp-writer skill in Anthropic's small-business plugin treats it as a question of its own. In the go/no-go, the check that decides whether to pursue an opportunity at all, reimbursement-basis awards get a specific cash-flow question. The skill gives its reason in its gotchas file: floating six months of costs has broken small nonprofits that won such awards. The question falls under the skill's warning about winning something the organization cannot deliver, and it is raised before the go decision, not after an award is announced.